**Stopped streams and flagged cases: two safety mechanisms on Claude Platform**

Developers sometimes merge streaming refusals and Enterprise Frontier Safeguards into one idea. They are distinct features, and each reaches a different audience.

**Streaming refusals reach client code.** In the Claude Messages API, streaming means the response arrives piece by piece as server-sent events during generation. If streaming classifiers detect a possible policy violation, they can stop the response, which then ends with `stop_reason` set to `"refusal"`. Code that consumes a stream should check for that value.

**Enterprise Frontier Safeguards reaches a review team.** This Messages API feature provides Zero Data Retention (ZDR) for eligible organizations that use Claude's most capable models. It has three defining properties:

1. Prompts and responses are copied in encrypted form. These copies are called Sealed Safety Data, and they are written to storage that the organization owns.
2. Automated safety monitoring finds and flags cases.
3. Anthropic Human Review is always off, which makes the organization's own team the reviewer of flagged cases.

The Safety Cases API connects that review to the organization's tooling. Through it, internal tools can list Safety Cases, read the flagged messages in them and submit the team's response.

A further arrangement, Enterprise Frontier Safeguards for customer traffic, extends the feature downstream. It has two conditions: the company offering the safeguards must be approved, and the customers receiving them must be eligible.